**Advice column: "We handle PHI and have not chosen a Claude platform yet"**

*Our organization handles protected health information (PHI). We could call the Claude API directly or go through AWS, Google Cloud, or Microsoft. Should we request zero data retention first?*

Ask for HIPAA readiness instead. It is the data handling arrangement meant for organizations with PHI, and zero data retention (ZDR) does not have to be added to it.

On the Claude API (`api.anthropic.com`), you need a signed Business Associate Agreement (BAA) together with a HIPAA-enabled organization. If your organization is eligible, it can review and execute the BAA and switch on HIPAA readiness from the Claude Console. Coverage then extends to the features that Anthropic's feature eligibility table marks as eligible, and no further. Sending PHI through the Console interface is not covered.

Claude Platform on AWS and Claude Models on Google Cloud (Anthropic managed) are also within HIPAA readiness, each for the eligible features that it supports. Both have their own requirements and setup. Take care with similar names: Amazon Bedrock and Claude Models on Google Cloud (Google managed) are partner-operated, and Anthropic's HIPAA readiness does not cover them.

Claude in Microsoft Foundry counts as an eligible service when you meet the HIPAA readiness requirements for Microsoft Foundry. Legacy ZDR, under which prompts and responses are not stored at rest after the response except to comply with law or combat misuse, is conditional on Foundry too. It is available to eligible customers who request it, subject to Anthropic's approval.

Whichever platform you pick, do not send PHI to a workspace that uses Enterprise Frontier Safeguards (EFS), which your BAA does not cover.